**I was told a payload diff always finds what breaks Claude's prompt cache. Mine shows no divergence in the shared history, yet writes are huge. We use thinking, if that matters.**

It can matter, and "always" is too strong. When thinking is enabled on a Claude model that strips prior-turn thinking blocks, the cache invalidation takes place on the server. Your request bodies contain no change to find, so a diff cannot localize it. Cache diagnostics, the opt-in server-side comparison of consecutive requests offered on some platforms, cannot localize it either.

The symptom is `cache_creation_input_tokens` close to the full conversation size on every request. This applies only to models that strip those blocks, so find out whether yours does before debugging further. Also rule out single turns that append more than 20 positions.